**We run a mixed Windows, Mac and Linux fleet on Claude Desktop on 3P. If I add OS-specific args for an MCP server, are they appended to the shared ones?**

They replace them. A `managedMcpServers` entry can carry `platformOverrides`, an object with `win32`, `darwin` and `linux` children. On that operating system each setting given takes the place of the entry's own, and lists and maps are swapped whole, never merged. A setting you leave out keeps the entry's value.

```json
"args": ["--mode", "default"],
"platformOverrides": {
  "linux": { "args": ["--mode", "headless"] }
}
```

Linux devices get only `--mode headless`. Check every block carefully, because a mistake under any one operating system drops the server on all of them.